A developer of a gardening-advice app has an agent write seasonal planting tips every week. She assumed each run would vanish once the tips were published, and is surprised that transcripts from months ago are still there.

Her weekly job is a scheduled deployment in Claude Managed Agents (beta), and each successful run creates a session. Sessions are stateful resources, and their transcripts persist until they are deleted. Clearing old ones is therefore her job.

Managed Agents, scheduled deployments included, is not eligible for zero data retention (ZDR). The one exception is self-hosted Managed Agents under Legacy ZDR. Managed Agents is also not eligible for HIPAA, and that holds for all of its sub-features. These data-handling terms apply to the `/v1/agents`, `/v1/sessions` and `/v1/environments` endpoints.